Ahead of submission season, a film festival's tech lead plans to add a workspace for the synopsis-screening tool through Terraform. The Google account that runs Terraform already has a role on the project, and she needs to know whether any role will do.

On Claude Models on Google Cloud (Anthropic managed), selected with `platform = "google_cloud"`, the Anthropic Terraform provider authenticates with Application Default Credentials. The account behind those credentials always needs an IAM role, a grant of permissions, on the project. Resources that act on the whole organization need one role in particular, `roles/claude.admin`. Both `anthropic_external_key` and `anthropic_workspace` are of that kind:

```hcl
resource "anthropic_workspace" "screening" {
  name = "screening"
}
```

She has `roles/claude.admin` granted to the account that applies this resource. The resource sits in a configuration separate from the one that uses the new workspace.